Dmitri is building a search tool for his engineering team that copies every entry from the public listing of Model Context Protocol (MCP) servers and shows them as ready to install. He skipped any filtering step on the theory that an official listing has already been vetted.

That theory does not hold for the official MCP Registry, which is currently in preview. The registry makes no guarantees about moderation, and anyone consuming it is told to assume minimal-to-no moderation. Its policy does call for removing malware, spam, illegal content and non-functioning servers, but entries that qualify for removal may still be present because nobody has taken them down yet. Dmitri should treat the scraped data as largely unreviewed and add his own review before presenting any server to colleagues as safe to install.